# When the Claude Code installer leaves PATH unchanged

A shell finds programs by searching the directories listed in the PATH environment variable. The Claude Code native installer puts `claude` in `~/.local/bin` on macOS and Linux, or in `%USERPROFILE%\.local\bin` on Windows, and prints `Added to PATH` when it updates PATH. In several setups it makes no PATH change, and the user adds the directory by hand. The cases below are some of them.

**Computers that an organization manages.** PATH stays as it was when the organization's managed settings apply on the computer. It also stays unchanged on a company Mac, where `/Library/Managed Preferences` holds a `.plist` file for an app that isn't Apple's, and on a Windows work account, where `USERDOMAIN` and `COMPUTERNAME` hold different values.

**The environment in which the installer ran.** The installer skips the PATH update inside WSL, and in CI, which means the `CI` environment variable is `true` or `1`. It skips the update when there is no terminal, meaning its output was redirected, as with `> install.log` or in a container build. It also skips the update when a different `claude` is still in PATH after the installer runs.

**An explicit opt-out.** A user who sets the environment variable `CLAUDE_CODE_INSTALL_SKIP_PATH` to `1` declines the update, and the installer leaves PATH untouched.

**Shell details on macOS and Linux.** The installer makes no change when the shell is something other than Zsh, Bash or fish. It makes none when the shell's startup file, such as `~/.zshrc`, is a symlink either.

Installers before v2.1.361 left PATH unchanged as well, and updates don't change it.